**Q: We just acquired a company and the budget doesn't mean much anymore. What else can I compare results against?**

Actual vs Prior Period fits that situation. The variance-analysis skill in Anthropic's finance plugin assigns it to trend analysis and sequential performance, and calls it useful when budget is not meaningful, naming new business lines and post-acquisition as examples.

Two more comparisons serve other needs. Actual vs Prior Year is for year-over-year growth analysis and seasonality-adjusted comparison. Forecast vs Budget shows how expectations have changed since planning, and the skill says it is useful for identifying planning accuracy issues.